An agent that needs to locate its skill files on a self-hosted Claude Managed Agents host (beta) may need a hint in its system prompt. Skills and repositories live in `/workspace` on Anthropic's cloud sandboxes, whereas a self-hosted worker defaults to whichever directory is current and writes skills to `<workdir>/skills/<name>/`. Update the system prompt whenever that working directory differs from `/workspace`. The directory itself is chosen with `--workdir` on the `ant` CLI worker or `workdir` on an SDK worker, spelled `Workdir` in Go.